**Configuring a first coding-agent request**

A developer wiring up a new coding agent on Claude Opus 5.6 wants long turns to finish and a sensible amount of thinking to begin with. Room for long turns comes from a token limit of 128,000, with the response streamed. The initial amount of thinking comes from the default level, `medium`. In request terms, that means `max_tokens` set to 128,000 and `output_config.effort` left at `medium` until tests on real tasks point to a different level.